# How to Join a Zoom Meeting with JWT Authentication on Windows

These steps follow the troubleshooting guide in the Zoom plugin for Claude, which covers the Zoom Meeting SDK on Windows.

**1. Authenticate with the listener already attached.** Register the event listener through `SetEvent()` first, and only then call `SDKAuth()`. The guide warns that the reverse order is too late for callbacks to work.

```cpp
AuthServiceEventListener* authListener = new AuthServiceEventListener(&OnAuthComplete);
authService->SetEvent(authListener);
authService->SDKAuth(authContext);
```

**2. Confirm the preconditions.** Authentication must have succeeded before the join. The meeting number should be correct and 10-11 digits long, the password must match if one is required, the host must have started the meeting, and the meeting must not be at capacity.

**3. Build the join parameters.** For JWT (JSON Web Token) authentication, the user type `SDK_UT_WITHOUT_LOGIN` is required. Leave `psw` empty when the meeting has no password.

```cpp
JoinParam joinParam;
joinParam.userType = SDK_UT_WITHOUT_LOGIN;

JoinParam4WithoutLogin withoutLoginParam;
withoutLoginParam.meetingNumber = 1234567890;
withoutLoginParam.userName = L"Bot User";
withoutLoginParam.psw = L"meeting_password";
withoutLoginParam.vanityID = nullptr;
withoutLoginParam.customer_key = nullptr;
withoutLoginParam.webinarToken = nullptr;
withoutLoginParam.isVideoOff = false;
withoutLoginParam.isAudioOff = false;

joinParam.param.withoutloginuserJoin = withoutLoginParam;
meetingService->Join(joinParam);
```

**4. Trace input errors back to their field.** Three meeting error codes point at values in this struct. Code 4, `MEETING_FAIL_PASSWORD_ERR`, means the password is wrong, so recheck `psw`. Code 5, `MEETING_FAIL_SESSION_ERR`, reports an invalid meeting session, and code 8, `MEETING_FAIL_MEETING_NOT_EXIST`, reports an invalid meeting number. For both, the guide's remedy is to verify the meeting number, which is the `meetingNumber` field.